Claude Opus 4.8 can stand behind Claude Fable 5.2 (`claude-fable-5-2`) as the model that the server turns to after a policy decline. The arrangement is a beta and is documented only for the Claude API and Claude Models on Google Cloud (Anthropic managed). In the Claude Go SDK it takes two fields on a request sent through `client.Beta.Messages.New`: the beta constant, and `Fallbacks` naming `anthropic.ModelClaudeOpus4_8`.

```go
Model: "claude-fable-5-2",
Betas: []anthropic.AnthropicBeta{anthropic.AnthropicBetaServerSideFallback2026_07_01},
Fallbacks: anthropic.BetaFallbacksParamUnion{
    OfBetaFallbackArray: []anthropic.BetaFallbackParam{
        {Model: anthropic.ModelClaudeOpus4_8},
    },
},
```